`client.messages.stream()` in the Anthropic Python SDK can be paired with `stream.get_final_message()` to fetch a long Claude response without processing events. The helper is called inside the `with` block, and the text is read from the resulting `Message` afterward:

```python
client = anthropic.Anthropic()

with client.messages.stream(
    max_tokens=128000,
    messages=[{"role": "user", "content": "Write a detailed analysis..."}],
    model="claude-opus-5-6",
) as stream:
    message = stream.get_final_message()

for block in message.content:
    if block.type == "text":
        print(block.text)
```

The closing loop walks `message.content` and prints only the blocks whose `type` is `"text"`.